A brand protection specialist has found six copies of her company's tutorial videos, five on one video site and one on a forum. What should she collect, and how many complaints does she need?

Step 2 of send mode in the takedown skill (`/ip-legal:takedown --send`), from the ip-legal plugin of Anthropic's claude-for-legal repository, lists what to gather. It asks for the platform or service provider, such as YouTube, Reddit or a web host. It asks for specific permalink URLs to the material. It wants a description of the material and how it infringes: verbatim copy, substantially similar, or derivative. It also asks for screenshots or other evidence preserved with the timestamp and URL visible.

One DMCA notice can cover multiple URLs if they are all from the same service. Her five links on the video site can share a notice, while the forum copy falls outside it.